`time.monotonic()` is the basis for a hard deadline in a hand-rolled Python loop that polls Claude Managed Agents events over raw HTTP. Track it at the loop level, and break or cancel if a single request exceeds your time budget. A watchdog thread can do this, and so can `asyncio.wait_for()` wrapped around async `httpx`. The measure is needed because `requests` and `httpx` read timeouts reset with every arriving byte.